**My SDK language has no preview accumulator for Claude Managed Agents, so I'm porting the logic by hand. Which invariants can I safely build on?**

There are two. The accumulate-and-reconcile pattern buffers `event_delta` text and then replaces it with the buffered `agent.message`, and it relies on these guarantees:

1. **Prefix.** Concatenate a preview's deltas in arrival order, keyed by `(event_id, index)`, and the result is a prefix of `content[index].text` in the buffered event. It can be shorter than the whole text, since deltas may be shed under load.
2. **One start, buffered event last.** A connection emits at most one `event_start` per `event_id`, and the buffered event is the last thing it delivers for that `id`.

Arrival of the buffered event isn't promised when a turn errors or is interrupted, so close any unreconciled preview at `span.model_request_end`.